A teacher named Sofia watches a colleague's chat draw a clickable seating chart in the middle of a conversation. At home she connects the same school server to a different chat program, one that also works with the Model Context Protocol (MCP), and the interactive chart never appears.

The chart is an MCP App, an interactive HTML interface that a server returns and a host such as Claude Desktop renders in the chat. MCP Apps is an extension to the core MCP specification, and host support for it varies by client. A program can work with MCP servers and still lack support for this extension.

Sofia should look up her program in the client matrix in the MCP documentation, which shows the clients that support MCP Apps. If hers is missing, she needs to connect the server to a client that does support them in order to use the chart.